For `claude-opus-5-6`, the Claude API ID of Claude Opus 5.6, the design target is long-running agentic coding and knowledge work. It is also the model to start with for most workloads. Five uses are typical of it: autonomous coding agents that run for multiple hours, large-scale refactoring, complex systems engineering, vision-heavy workflows and computer use.